"We trust authenticated clients" is the kind of statement that can simplify or eliminate an entire class of critical findings when supplied at triage as part of a threat model. Without that context, a model may overrate bugs, not seeing upstream authentication or a web application firewall, and not knowing whether a SQL injection comes from an unauthenticated request (critical) or an admin-only config file (a non-issue). One team that found the model often overconfident handed the triage agent the same threat model used in discovery. Anthropic explains this in its May 2026 Claude Opus guide, "Using LLMs to secure source code."